To summarize a team's work over a stretch of time, nearly always a single week, Claude can be directed to use three sections: one for Progress, one for Plans and one for Problems. This three-part report is the 3P update, described in `skills/internal-comms/examples/3p-updates.md`, a file of the internal-comms skill in Anthropic's GitHub repository anthropics/skills.